# F6 and Shift+F6 in Claude Slides and Claude Design

F6 moves focus to the next area of the editor in Claude Slides and Claude Design, and Shift+F6 moves it to the previous area. Areas are the editor's divisions, such as a toolbar, the slide or the canvas, and the properties panel. Cmd+F6 (Ctrl+F6 on Windows) can replace F6, with or without Shift. On a Mac laptop whose top row controls brightness and volume, hold Fn as well, as in Fn+F6.